**I'm about to add the Accessfy Accessibility Checker – WCAG 2.2 plugin to Claude. What actually gets installed? I assume it's all cloud-based.**

That assumption is off on at least one point: the marketplace listing marks the Accessfy component as "Runs on your computer." Alongside it, the plugin includes `accessfy-audit`, which checks content for WCAG 2.2 (Web Content Accessibility Guidelines) problems, and `accessfy-auditor`, which runs a check-and-fix loop on a page and its source code. You also get five slash commands: `/audit`, `/doc`, `/fix`, `/report` and `/sr`. The last item is `PostToolUse`, which the listing describes as "Runs after a tool call."